The office manager at an architecture studio, Helen, tried a prototype inbox assistant whose only button read "Send email". She said it saved her nothing, because her real chore is chasing one client, ACME Corp, about late invoices.

Her developer finds the remedy in the email-agent demo of the anthropics/claude-agent-sdk-demos repository. Its Actions Specification (v2) defines actions as operations triggered with one click in chat, each instantiated from a template that holds metadata, a parameter schema and a handler function. It recommends user-specific templates, tailored to the user's own workflows, vendors, customers and processes. The example given is `send-payment-reminder-to-acme` rather than a generic `send-email`.

The developer therefore lists Helen's recurring chores and writes one TypeScript template per chore, beginning with `agent/custom_scripts/actions/send-payment-reminder-to-acme.ts`. The chat agent then fills in precise parameters, such as the invoice number, during conversation.